A Client ID Metadata Document, the JSON fetched from an MCP client's URL-formatted `client_id`, goes through four checks at the authorization server in SEP-991, the Model Context Protocol (MCP) proposal created 2025-07-07. The `client_id` matches the URL, the `redirect_uri` is in the allowed list, the document structure is valid, and the trust policy allows the domain. If validation fails, the server returns an error response with `error=invalid_client` or `invalid_request`.